On Amazon Bedrock, including bedrock-runtime, and on Google managed Claude Models on Google Cloud, the credit token from a Claude refusal is tied to the caller's identity, because those platforms have no workspaces. That token is what gets a retry on another model billed at cache read prices. The same capability is also offered on Microsoft Foundry, Claude Platform on AWS, Anthropic managed Claude Models on Google Cloud and the Claude API. On all of them it is a beta named fallback credit, with the header `fallback-credit-2026-07-01`.